**Our users sign in through Okta without trouble, so why doesn't Claude recognize the seats we provisioned for them?**

Claude matches a single sign-on (SSO) login to a provisioned seat by email address, which is its primary identifier, and the two strings must match exactly. Okta sets up the two sides independently. SCIM provisioning, which creates the seats, is configured in the Provisioning → To App tab. SAML or OIDC SSO is configured in the Sign On tab. Each tab can pull the email from a different Okta profile field, so a seat may be created under one value while the login asserts another. That is an Okta SSO/SCIM email mismatch, and it can occur on Enterprise plans and in Console organizations that use SCIM provisioning.